A local build of the Claude Agent SDK for Python yields two artifacts: a wheel, which has the Claude Code CLI for your platform bundled in it, and a source distribution. Fetching the CLI, placing it in the wheel, building both outputs and checking the package with twine are all handled by one script, started with `python scripts/build_wheel.py`.